**We're on Amazon Bedrock with a custom model ID, and my effort settings seem to do nothing at all. Known quirk?**

It can happen on versions before Claude Desktop 20.24353.0. On Amazon Bedrock and Google Cloud's Agent Platform, Claude Desktop on third-party (3P) might not send an effort level for a model ID that it doesn't recognize and that has no `behavesAs`. In that case, neither `maxEffort` (the highest level for the model) nor `defaultModelEffort` (the default model's starting level) has any effect.

To make both settings apply, set `behavesAs` on the model's `inferenceModels` entry to the full ID of the Claude model behind it, such as `claude-sonnet-5`. That field requires Claude Desktop 4.29.0 or later.